The overlap between the old and new Compose projects in a no-gap change to a Claude Enterprise MCP tunnel begins when the second project's tunnel client connects. From that moment, a member's call can be taken by either project on the Docker Compose host. The first project is still running at this point, since it is stopped only in the last step. The test step that follows accounts for this: you keep making tool calls from Claude until the new project's `mcp-proxy` log shows `request completed` with status `200` or `202`.